In a bus-timetable planner, old reasoning is pruned from the front of the history one thinking block at a time. That follows the rule of leaving out only the oldest blocks, yet some requests still fail. The failing ones cut inside a turn like this:

```json
{
  "role": "assistant",
  "content": [
    { "type": "thinking", "thinking": "", "signature": "..." },
    { "type": "thinking", "thinking": "", "signature": "..." },
    { "type": "text", "text": "Route 9 needs a later departure." }
  ]
}
```

On Claude models with preserved thinking, such as Claude Sonnet 5.6, thinking blocks in one turn with no other block between them are checked together. Removing the first and keeping the second splits that group, so the Claude API request can fail the prefix check with a 400 error. Have the pruner treat each run of adjacent thinking blocks as one unit: leave out the whole run or none of it.